**Q: Our warehouse is enormous, and the agent often fails to find a table even though it's documented. How does Anthropic handle that?**

Anthropic's data team calls this retrieval failure, and its answer is a knowledge skill. In its June 2026 article on self-service analytics with Claude, the team recommends creating pairwise skills: a knowledge skill and a runbook skill. In Claude Code, a skill is a folder of markdown read on demand. The knowledge skill is a thin top-level router. It tells the agent to try the semantic layer (the compiled metric and dimension definitions) first, and if there's no coverage, points to ~30 reference files for the domain describing tables, columns, joins and gotchas, loaded on demand. This narrows a million-field warehouse to a few dozen curated files before a query is ever written.